What can Anthropic remove for good from your Amazon S3 bucket under Enterprise Frontier Safeguards (beta) customer-owned storage? The answer depends on the content. Safety Cases, summaries and Safety Notices can be permanently deleted through the `review` IAM role. Transcript versions in `transcripts/` go through `transcripts`, test objects and their versions in `verify/` through `verify`, and object versions in `media/` through `media-erasure`. Delete markers, with no removal of any object version, are the limit of the `maintenance` role's deletion power.